A platform engineer is porting her error-triage setup to the relocated copy of an Anthropic sample. Her old notes pick the model through an override, and she cannot find any place for it in the new project.

Her notes refer to `COOKBOOK_MODEL`, an override from the claude-cookbooks version of the Sentry × Claude Managed Agents example. It was removed when the example moved to anthropics/claude-quickstarts. The model is now chosen in the agent's definition, by setting `model` in this file:

```
agents/sentry-triage/agent.yaml
```

Because this is a change to the agent, she applies it the way the example handles any agent change: after editing the YAML, she re-runs the setup script, which also re-pins the deployment to the new version.

```
./agents/setup.sh
```

She can then strike `COOKBOOK_MODEL` from her notes.